**We upgraded our main model to Claude Mythos 5.2 and left Mythos 5.1 as the advisor, figuring an older advisor is fine. Is it?**

It isn't. With the advisor tool, which is in beta, the executor (the model running the request) limits which models can act as its advisor. A Claude Mythos 5.2 executor accepts exactly two: Claude Mythos 5.2 and Claude Fable 5.2. A Claude Mythos 5.1 or Claude Fable 5.1 advisor returns a 400 error.

Treat the advisor's `model` as a second model name to update. When the executor becomes `claude-mythos-5-2`, set the advisor's `model` to `claude-mythos-5-2` or `claude-fable-5-2` in the same change.